A slide can come out looking wrong once it is rendered. One presentation plugin in the Claude marketplace addresses this by examining the way every slide renders and then repairing whatever appears off, according to the claim in its claude.com listing. The plugin that performs this check and fix while building and editing decks in the chat is Beautiful.ai.